**Q: Claude apps gateway in Docker Compose on my laptop, no ingress. What changes to test sign-in?**

Make three changes for a local Compose setup of the Claude apps gateway. First, point `public_url` at localhost in `gateway.yaml` and restart the gateway, because the links in the browser sign-in check are built from this value:

```yaml
listen:
  host: 0.0.0.0
  port: 8080
  public_url: http://localhost:8080
```

Second, open the OAuth client you registered in your identity provider and add `http://localhost:8080/oauth/callback` as a second redirect URI.

Third, use the local address in the discovery and device-authorization checks:

```bash
curl -s http://localhost:8080/.well-known/oauth-authorization-server | jq
curl -s -X POST http://localhost:8080/oauth/device_authorization | jq
```

If you test from Windows PowerShell, type `curl.exe` in place of `curl`.